**A planning conversation before adopting Claude Fable 5.2**

Ines maintains a long-running agent on Claude Fable 5.1, and her own code builds its Claude API requests. Tom is reviewing her upgrade plan.

**Tom:** What limits are you designing for?

**Ines:** Claude Fable 5.2 has a 1M token context window, which is both default and maximum, and 128k max output tokens. Its tokenizer is the one introduced with Claude Opus 4.7. Claude Mythos 5.2 matches all three.

**Tom:** Your loop deletes old messages to save room. That fails the prefix check, the API's test of whether anything before a thinking block has changed since the model produced it. On Claude Fable 5.2 a failure is a 400 error.

**Ines:** What does safe code look like?

**Tom:** It holds `system` and `tools` constant for the entire conversation. It appends to `messages` and never changes, reorders, or removes what is already there. It returns each assistant turn just as the API sent it, every block in the same order. Yours alters history, so test it before switching. The same advice applies to code on Claude Mythos 5.1.

**Ines:** Is that the only breaking change?

**Tom:** It's one of four. Second, most models can't read Claude Fable 5.2's thinking blocks, so going back to Claude Fable 5.1 drops them with no error. Third, declaring the earlier `computer_20251124` computer use tool returns an error on every platform but Amazon Bedrock.

**Ines:** And the fourth?

**Tom:** The advisor tool, which is in beta. Once your executor is Claude Fable 5.2, its advisor has to be Claude Fable 5.2 or Claude Mythos 5.2.